Visitors at a museum's video kiosk complain that the speaker is too loud and that the remote guide can barely hear them. Arjun maintains the kiosk's Linux software and is looking for where such adjustments live.

The Zoom Video SDK for Linux groups them in settings helpers, which configure audio, video and share settings. The singleton-hierarchy guide in the partner-built Zoom plugin (anthropics/knowledge-work-plugins) lists three, each obtained from the SDK singleton, `video_sdk_obj`:

```cpp
IZoomVideoSDKAudioSettingHelper* audioSettings = video_sdk_obj->getAudioSettingHelper();
audioSettings->setMicVolume(volume);
audioSettings->setSpeakerVolume(volume);

IZoomVideoSDKVideoSettingHelper* videoSettings = video_sdk_obj->getVideoSettingHelper();
videoSettings->setOriginalSizeMode(true);

IZoomVideoSDKShareSettingHelper* shareSettings = video_sdk_obj->getShareSettingHelper();
```

Arjun's fix uses the audio one: `setSpeakerVolume()` for the loud speaker and `setMicVolume()` for the quiet microphone. The video settings helper offers `setOriginalSizeMode(true)`, and `getShareSettingHelper()` returns the helper for share settings. These objects are separate from the Audio, Video and Share Helpers that start and stop your streams.